**400 error with the advisor tool after changing only the executor to `claude-mythos-5-2`. Cause?**

Check which model is set as the advisor. The advisor tool pairs an executor, the model that uses the tool, with an advisor model. As of November 9, 2026, when Claude Fable 5.2 or Claude Mythos 5.2 was the executor, only two advisors were accepted: Claude Fable 5.2 and Claude Mythos 5.2. Any other advisor returned a 400 error.

If the advisor is still an older choice, such as Claude Fable 5.1, change it to `claude-fable-5-2` or `claude-mythos-5-2`. The restriction was one of four changes from Claude Fable 5.1 that Anthropic said could break code on these models.